**App tools and embedded sites in public preview**

Developers were given a public preview of Claude's support for app tools and embedded sites, according to Anthropic's Claude changelog. Those two features were named as examples of wider support for one extension, the same one that underlies interactive connectors, which show connected tools inside Claude. That extension is called MCP Apps.